Making a work tool available to Claude in every conversation takes a single authorization rather than a new one for each task. In Claude Cowork, that authorization is part of adding a connector, the feature that plugs Claude into systems like Salesforce or Microsoft 365. Each tool needs its own connector, so the setup consists of adding one for every tool Claude is meant to use. Once a tool's connector has been authorized, any later conversation can draw on it.